An AWS-signed OIDC token is the credential that an AWS workload exchanges for Claude API access under Workload Identity Federation (WIF). On the recommended path, it comes from the AWS STS `GetWebIdentityToken` API. STS issues it on the strength of the ambient AWS credentials, meaning those already present in the workload's environment, and the token asserts the caller's IAM identity. Reliance on ambient credentials is why one integration serves Lambda, EC2, ECS, and EKS.